When talking to Fortune 500 teams, two things matter a lot in the view of Postman CEO Abhinav Asthana: availability through Amazon Bedrock and a "mature enterprise governance story." Postman's customers also have expectations about information usage and organizational governance, and Anthropic's approach matched them. Anthropic's Postman case study gives these considerations of trust and fit, beyond raw performance, as reasons the company decided on Claude.